`event_deltas[]` is an optional parameter on StreamEvents, the endpoint that streams session events over SSE (server-sent events) in the Claude Managed Agents beta. Its value is `agent.message` or `agent.thinking`. Supplying it opts the stream in to live previews, which arrive as `event_start` and `event_delta` events.

```
GET /v1/sessions/{session_id}/events/stream?event_deltas[]=agent.message
```